**Q: Our procurement portal sits behind a login. How does Claude get in when I run a Cowork task on it?**

You log in first. When Cowork handles browser work through Claude in Chrome, Claude works within your authenticated browser session, meaning the session in which you are already signed in. So open the procurement portal in Chrome and sign in before you start the task. The Claude in Chrome connector should be ready beforehand as well: install Claude in Chrome, enable the connector under Settings > Connectors, and select it from the Connectors menu in your Cowork session. With both done, Claude can open the portal and fill the intake forms.